When a storm grounds flights, an airline's rebooking chat must start waiving change fees in conversations already underway. The current code rewrites the top-level `system` field, and every open chat loses its prompt cache, because that edit changes the very beginning of the prompt.

A mid-conversation system message solves this in the Messages API on supported models such as Claude Fable 5.1. The app appends a message with `role` `"system"` to `messages` at the point where the instruction starts to apply:

```json
"messages": [
  {"role": "user", "content": "What is my flight's status?"},
  {"role": "assistant", "content": "It is delayed by two hours."},
  {"role": "user", "content": "Can I move to tomorrow?"},
  {"role": "system", "content": "Change fees are waived from now on."}
]
```

The text is applied as a system instruction, not as user text. The earlier prefix is unchanged, so it is still read from cache, provided the request enables caching with `cache_control`.